**Code Review: An Unnecessary Model Check in a Python Tool Definition**

A pull request for a Python service on the Claude API adds fine-grained tool streaming, the feature that streams a tool's input without server-side buffering or JSON validation. The author enabled it only for models on a hand-kept allowlist:

```python
EAGER_MODELS = {"claude-opus-5-6"}

def weather_tool(model):
    tool = {
        "name": "get_weather",
        "description": "Get current weather for a city",
        "input_schema": {
            "type": "object",
            "properties": {"city": {"type": "string"}},
            "required": ["city"],
        },
    }
    if model in EAGER_MODELS:
        tool["eager_input_streaming"] = True
    return tool
```

**Reviewer comment 1.** The allowlist can go. Fine-grained tool streaming works on every Claude model, and the Messages API lists it as Available for all models. As written, any model outside the set gets standard buffered streaming, because the field is omitted and we send no beta header. Suggested replacement:

```python
def weather_tool():
    return {
        "name": "get_weather",
        "description": "Get current weather for a city",
        "eager_input_streaming": True,
        "input_schema": {
            "type": "object",
            "properties": {"city": {"type": "string"}},
            "required": ["city"],
        },
    }
```

**Reviewer comment 2.** One place where the model does matter is data handling. The feature is eligible for zero data retention, but restrictions apply to Covered Models. That condition qualifies the retention status, and it does not shrink the set of models that can stream tool input this way. The eligibility is stated for `/v1/messages`, the Messages API endpoint.

**Reviewer comment 3.** Since fragments arrive unvalidated, wrap `json.loads` on the accumulated input in a `try` block that catches `json.JSONDecodeError`.